Dropping thinking blocks is the opt-in alternative to a preserved thinking error in the Messages API. Preserved thinking rejects requests that modify the context before a thinking block (Claude's encrypted reasoning record). It covers all accounts on Claude Fable 5.2 and Claude Mythos 5.2, and accounts created on or after August 31, 2026 (00:00 UTC) on Claude Fable 5.1, Claude Opus 5.5, Claude Sonnet 5.5, and Claude Haiku 5.5. With the opt-in, the request goes through, the model responds without seeing the affected blocks, and the response reports which ones were dropped. Output tokens can rise significantly, so the option is a stopgap.